**Troubleshooting Claude Code on Amazon Bedrock: application inference profile ARNs**

*Symptom 1: requests succeed, but each new model costs an extra round-trip.*

Check whether your credentials include `bedrock:GetInferenceProfile`. Claude Code chooses a request shape based on the foundation model it is calling, and this permission is how it learns which foundation model backs an application inference profile ARN. When the token lacks the permission, Claude Code recovers automatically by retrying once with the alternate shape. Nothing fails, but the retry adds a round-trip for every new model. Deployments that authenticate with `AWS_BEARER_TOKEN_BEDROCK` hit this most often, since such a token's policy is typically narrower than a full IAM role.

To remove the retry, grant the permission. Compare your policy against the full set of four Bedrock actions that Claude Code's IAM policy allows:

- `bedrock:InvokeModel`
- `bedrock:InvokeModelWithResponseStream`
- `bedrock:ListInferenceProfiles`
- `bedrock:GetInferenceProfile`

The standard policy applies them to `arn:aws:bedrock:*:*:inference-profile/*`, `arn:aws:bedrock:*:*:application-inference-profile/*`, and `arn:aws:bedrock:*:*:foundation-model/*`. Narrowing the resources to specific inference profile ARNs is a supported way to make the policy more restrictive.

*Symptom 2: a session on an application inference profile ARN doesn't have the 1M token context window.*

Look at your `modelOverrides` setting, which maps models to your own inference profiles. An application inference profile ARN gets the 1M window when a `modelOverrides` entry maps its model to that ARN, so add the entry if it's missing.